`references/events.md` is a reference file in the webhooks skill of the Zoom plugin, a partner-built Claude plugin in the GitHub repository anthropics/knowledge-work-plugins. It catalogs webhook events, the messages that Zoom sends when certain actions take place. The file sorts them into four groups: meeting events, recording events, user events and webinar events. Each group is a table that pairs an event name with a short description.